A bookkeeper compares position numbers from two forms that Claude is working on, one with typeable boxes and one without. On the first, items near the top of the page have large vertical numbers. On the second, they have small ones. She suspects an error.

Both can be correct, because the pdf skill in Anthropic's anthropics/skills repository uses two vertical conventions in its FORMS.md file. For fillable forms, `extract_form_field_info.py` gives each field a bounding box called `rect`, ordered [left, bottom, right, top], with y=0 at the bottom of the page. For non-fillable forms handled by "Approach A: Structure-Based Coordinates", which works from form_structure.json as written by `extract_form_structure.py`, y=0 is at the top of the page and y increases downward. A small y value therefore means near the bottom edge in a `rect` and near the top edge in form_structure.json.